Kenji is writing code that stores the result after registering an encryption key with Claude. His validation insists that every identifier begin with `ekey_`, and it fails when a colleague runs it on Claude Platform on AWS.

`POST /v1/organizations/external_keys` returns an `ExternalKey` object describing the new CMEK external key config. Its `id` is a tagged ID prefixed `ekey_` or, on Claude Platform on AWS, an AWS KMS key's ARN, so Kenji's check has to allow both forms. The object also has `type` (`"external_key"`), `attachment`, `created_at`, `updated_at`, `display_name`, `geo`, `provider_config` and `user_profile_id`. Both `display_name` and `user_profile_id` can be null. Part of a response looks like this:

```json
{
  "id": "ekey_01SDCCSbTxrXDpWc1phhtcfK",
  "type": "external_key",
  "display_name": "prod-us-key",
  "geo": "us",
  "created_at": "2024-10-30T23:58:27.427722Z"
}
```